A team whose repository does everything through pytest should get its Claude app eval as a pytest too, and a team that keeps Click CLIs under `scripts/` should get one more Click command. The existing conventions of the codebase decide the form. This holds for the eval runner, the piece that executes the app on each test case and grades the result, which should also be kept simple.